# Design note: who sets each claim in a workload authorization grant

An OAuth authorization server that accepts workload authorization grants from Claude Managed Agents (beta, available by request) parses a JWT whose values have three origins: Anthropic, the server's own metadata, and the customer that runs the agents. A data model for the grant can follow that split.

**From Anthropic.** This group includes `workspace`, the ID of the workspace where the session runs, and `platform`, which is `managed_agents`. It also includes `agent_id`, which names the calling agent. When the call comes from an inline agent or an outcome evaluation, `agent_id` is the ID of the session's agent.

**From your metadata.** Only `aud` has this origin. It is an array whose sole entry is your server's issuer URL, written exactly as your metadata has it, for example `["https://auth.example.com"]`.

**From the customer.** Three claims depend on the customer's setup, so the parser should model them as optional:

* `nickname` is the agent's name, cut to 64 characters, and it might be missing.
* `scope` is the scope configured on the customer's credential, if there is one.
* `aud_tenant` is your identifier for the customer's account, present if the credential includes one.

Optional parsing doesn't remove the policy check: a server that uses `aud_tenant` rejects a grant that lacks it.

**Anything else.** The parser should skip claims that it doesn't recognize.